**The `allowUnsandboxedCommands` setting in Claude Code**

`allowUnsandboxedCommands` is a sandbox setting that Claude Code added in version 2.0.30, released on October 30, 2025. Its purpose is to disable the escape hatch named dangerouslyDisableSandbox, and it does so at policy level. The setting came ten days after version 2.0.24, dated October 20, 2025, released a sandbox mode for the BashTool on Linux and Mac.